To recognize an Okta service app in Claude API Workload Identity Federation, a federation rule can look either at custom claims or at the app's Client ID. The custom route starts in the Okta authorization server's **Claims** tab, where the claim is added, and ends in the rule's `claims` map or in a `condition` written in Common Expression Language (CEL). The Client ID route relies on the token's `sub` claim, and the rule carries the ID in `match.subject_prefix`:

```json
"match": {"subject_prefix": "0oa1b2c3d4e5f6g7h8i9", "audience": "https://api.anthropic.com"}
```